**Comparing the Three Skill Groups in the FiftyOne Plugin**

The FiftyOne plugin in the Claude plugin marketplace supports building high-quality datasets and computer vision models with FiftyOne, Voxel51's open-source platform. Its listing sorts the skills into core data skills, model skills and development skills, which differ in what they work on.

| Group | Works on | Typical tasks |
|---|---|---|
| Core data skills | Datasets | Importing, exporting and curating data |
| Model skills | Models and their results | Running Zoo models and evaluating results |
| Development skills | Code, interfaces and notebooks | Scaffolding plugins, building UIs, troubleshooting |

Among the core data skills is a dataset curation pipeline with 8 phases. It covers quality checks, the removal of duplicates, analysis of class balance, audits of annotations, and splitting into train, val and test sets.

The model skills handle both inference and measurement. They run Zoo models for detection, classification and segmentation, and then evaluate the results using mAP, precision, recall and confusion matrices.

Development skills address the developer's own work with FiftyOne. They help scaffold custom FiftyOne plugins that have operators and panels, and they help build UIs with the VOODO design system. The same group generates Jupyter notebooks and enforces FiftyOne's code style conventions. Troubleshooting also belongs here, for common issues like persistence, connections and performance.

A question about whether classes are balanced therefore falls to the core data skills, a question about a detector's precision and recall falls to the model skills, and a connection problem falls to the development skills.